Suppose a team wants to retire a Managed Agents environment while some sessions still use it. Deletion is not available in that state, because `$client->beta->environments->delete($environment->id)` works only for an environment that no session references. The option that lets those sessions carry on while turning the environment read-only is archiving, which the Claude PHP SDK offers as the beta method `$client->beta->environments->archive()`.

```php
$client->beta->environments->archive($environment->id);
```